Not every competition math request needs the whole solving pipeline. Someone who says "Simplify this proof" is routed straight to step 8, presentation, and someone who asks "Is this proof correct?" goes to step 4, verification, where adversarial and spec-gaming checks apply. Numeric AIME answers are settled by a majority vote over best-of-N attempts and get just an answer check, while IMO, Putnam and USAMO proofs receive the full workflow and 5-pass adversarial verification. This routing is defined by Anthropic's math-olympiad skill in anthropics/claude-plugins-official.